An appliance-repair assistant holds thousands of open job threads, all answered so far by Claude Opus 5. During the move to Claude Fable 5.1, the team also wants to correct outdated part numbers in early technician messages, and fears this will void the stored reasoning.

Claude Fable 5.1 runs a prefix check on the Claude API: a replayed `thinking` block is valid only if the conversation before it is unchanged. A block from an older model such as Claude Opus 5 carries no conversation record for Claude Fable 5.1 to compare, so an edit placed before it does not invalidate it.

The exposure begins with the first turn that Claude Fable 5.1 produces, and only its own turns can fail the check. The team should correct the part numbers before that first turn and leave earlier messages untouched afterwards.